A backend developer at a logistics firm has a configured agent already running in Claude Managed Agents. Each time a setting needs to change, he has been creating a fresh copy and abandoning the old one, which leaves stale entries behind.

The Claude API can modify the existing deployment, the configured agent instance, through the Update Deployment endpoint: `POST /v1/deployments/{deployment_id}`. The `deployment_id` path parameter says which deployment to change. Anthropic's example request carries the beta header `anthropic-beta: managed-agents-2026-04-01`:

```bash
curl https://api.anthropic.com/v1/deployments/$DEPLOYMENT_ID \
    -H 'Content-Type: application/json' \
    -H 'anthropic-version: 2026-10-21' \
    -H 'anthropic-beta: managed-agents-2026-04-01' \
    -H "Authorization: Bearer $ANTHROPIC_API_KEY" \
    -d '{"name": "Daily order report"}'
```

A successful call responds with status 200 and the updated `BetaManagedAgentsDeployment` object, so he can check the new values directly in the reply.